How you started parallel work in Claude Code decides how you monitor it. Sessions running in the background appear when you run `claude agents`, the command for the research-preview agent view. A background subagent with a name, inside your current session, shows its status once you type `@` plus its first letter. For every background item of the current session, use `/tasks`. Runs of a dynamic workflow, a script that orchestrates many subagents, are tracked with `/workflows`.